**On a self-hosted Claude Managed Agents server, who makes environments, and how do we see whether one has workers?**

Administrators create environments. In the console, the webpage that the server serves at its API address, they can also open an environment's **Workers** tab to see that environment's workers.

The tab is useful before anyone starts a session with a blank agent. Built-in tools such as `bash` run on a worker, so the session needs an environment that a worker is polling. People with the `developer` or `user` role see every environment and select one when they start a session, while creating environments is the administrators' job.